When is a team of models even worth a trial? A developer of a Claude-powered crop-advice app wants a quick filter before spending eval runs on the idea.

An eval-driven cost-reduction search places multi-model topologies behind a task-shape preflight, and three documented situations merit one. The executor is the model that carries out the work.

- **The executor must be cheap or non-Claude.** One up-front plan call by the strong model, with zero mid-run interaction, can pay.
- **The executor is genuinely weak.** Advisors pay below the lead's tier, with a floor.
- **The task has a visible, checkable artifact.** Verification transfers between models; capability does not.

Her app freely chooses its model and returns prose advice, so none applies. The usual answer holds: one strong model at the right effort, which beat every team shape measured on representative benchmark evals. She should verify that on her own eval.